You expected an approval prompt for a shell command in self-hosted Claude Managed Agents, but the `bash` call was rejected outright. Look at the command for characters you can't see, such as a pasted non-breaking space or a Windows line ending. Because certain invisible and control characters can conceal text, the server denies these calls under the `always_ask` permission policy. Telling the agent to use escape sequences for those characters fixes the denial.